Leaving `ANTHROPIC_AWS_WORKSPACE_ID` unset produces no error in Anthropic's `ant` CLI, so a command that runs without complaint does not prove it reached Claude Platform on AWS. Routing there depends on having that variable and `AWS_REGION` set, involves no client object, and covers every command other than `ant beta:worker`. The command that confirms the setup is `ant auth status`.